**Signing in to Claude Code with /login and a Console account**

The `/login` command in Claude Code lets developers sign in with their Console account if their organization doesn't allow API keys. Because this route uses the Console account, no one has to create an API key first. Anthropic announced the option in the same changelog entry that introduced the `modelPicker` and `modelPricing` settings. A developer starts the sign-in by running:

```
/login
```